The CourtListener plugin, according to its Claude marketplace listing, gives Claude access to five kinds of legal material. These are millions of U.S. court opinions, PACER dockets, judge profiles, oral arguments and citation data. All of it comes through CourtListener, the legal research platform of the Free Law Project, to which the plugin connects Claude.